**Q: I'm planning hires in a few countries and want to compare what they'd cost. Does the Deel plugin for Claude have anything for running those numbers?**

It does. The Deel plugin in the Claude marketplace includes four calculation tools:

- `calculate_employment_cost`
- `calculate_employment_cost_for_multiple_countries`
- `calculate_eor_versus_entity_hiring_costs`
- `calculate_take_home_pay`

For a comparison across countries, the name of the second tool matches your case. The third is named for comparing the cost of hiring through an EOR (employer of record) with hiring through an entity, and the fourth is named for working out take-home pay. Deel's listing counts running payroll calculations among the things you can do in natural language once Claude is connected to your Deel account.